Two pieces of Hannah's support-bot code call the same 45-second lookup. One finishes fine, and the other is cut off every time, though she configured no time limit for either.

Both are hook callbacks in the Claude Agent SDK, and Claude Code applies a per-event default when the `HookMatcher` that registers a callback has no `timeout`. Most events get 600 seconds. `UserPromptSubmit`, `Interrupt`, `PreModelSwitch` and `PostModelSwitch` get 30 seconds, and `MessageDisplay` gets 10. `SessionEnd` callbacks, which can be registered in TypeScript but not in the Python SDK, run under the shorter SessionEnd timeout budget, 1.5 seconds by default.

Hannah's working callback is on `PostToolUse`, with 600 seconds available. The failing one is on `UserPromptSubmit`, where 30 seconds is too little. She sets a higher `timeout`, in seconds, on that callback's `HookMatcher`.